**Hosted file or TXT record: proving a domain to the MCP Registry**

To publish a server under your own domain's namespace in the official MCP Registry (currently in preview), you show control of that domain in one of two ways. Placing a TXT record in DNS is called DNS authentication. Serving a file from the well-known path on your site, so that `example.com` answers at `https://example.com/.well-known/mcp-registry-auth`, is the alternative. That second method, built on the `/.well-known/mcp-registry-auth` file, is HTTP authentication.